Whether every key event actually arrives is one of the questions to ask about Facebook and Instagram tracking through the Meta pixel and Conversions API. Others concern browser against server counts, deduplication keys, event match quality and the fixes Meta itself offers. The Claude marketplace plugin Meta Ads Skills by PaidSync.ai covers these checks in its skill `meta-pixel-capi-check`.